**Tekton: Reconstructing Historic Buildings from Documented Sources**

Tekton is a platform that rebuilds historic structures as 3D models. It won first place at Anthropic's Claude Opus 4.8 Build Day hackathon in June 2026. Its makers, Holly Tang and Austin Burgess, designed it for academic validation, restoration work and cultural preservation, and they began with Tang Dynasty architecture and the spire of Notre-Dame.

A reconstruction starts with research. Given a historical building, Claude collects schematics, construction documents, photographs and diagrams. From this material it assembles the model step by step, across 339 incremental construction states.

The central idea is what the team calls an "evidence chain," which runs from source material to verified model. Clicking any component reveals where that detail came from and why it was placed there.

Verification ran entirely on Claude Opus 4.8. Independent verifier sub-agents graded each reconstruction, working in isolated context windows. Self-correction loops rechecked the placement of components until all 20 tests passed. Because every build was measured against the historical record and its citations, the finished model follows the documented rules of how the structure was originally built.

The project grew from a prototype. Tang, a designer who has been helping with Burgess's startup Pearl, had built a single reconstruction on her own, and Burgess scaled the approach to work on any building, end to end. They had met a month before the hackathon at a Code with Claude event. During the build they rendered the Notre-Dame spire at scale first, but time ran out before the full cathedral was done. The two want to make Tekton open source so that museums, historians, nonprofits and governments can build on it.